Two messages reach a web hosting provider within a minute. A hobbyist says a blog loads slowly, and a large retailer on a premium plan writes in Portuguese that its storefront is crawling during a sale. The sorter, built with Claude on the Claude API, correctly tags both as performance problems and puts them in the same line.

The tag captures user intent, meaning what the customer wants, but intent is not the only input. Routing and prioritization might also be influenced by urgency, customer type, SLAs (service level agreements) or language, and an automated routing system built with Claude should take such criteria into account.

The developer extends the design to consider all four. The retailer's ticket is urgent, comes from a premium customer with its own SLA and is written in Portuguese, so it can be prioritized and sent to an agent who speaks that language.